**Q: How much boilerplate does it take to get an MCP server going in Python? I'm expecting to wire up connections and message handling myself.**

Very little, and you don't write that wiring. In version 1 of the MCP Python SDK, you import `FastMCP` and create the server in one line:

```python
from mcp.server.fastmcp import FastMCP

mcp = FastMCP("DocumentMCP", log_level="ERROR")
```

The resulting `mcp` object is a fully functional MCP server that handles tool definitions, client connections and message routing. From there, you add tools by placing the `@mcp.tool` decorator on Python functions. Install `"mcp[cli]<2"` to get version 1, because version 2 renamed `FastMCP` to `MCPServer` and this import fails on it.